**Q: Connected `mcpdo` to a URL without naming it. Putting `@` in front of the URL doesn't work. How do I target it?**

Use `--conn <url>`. In `mcpdo`, the experimental MCP Inspector client, a command picks its connection with `@name` or with `--connection <name>`, whose shorthand is `--conn`. The `@name` form takes only letters, digits, `_`, `.` and `-`, so a connection named after a URL can only be addressed through `--conn`:

```bash
mcpdo @my-server tools/list                       # ordinary name
mcpdo --conn my-server tools/list                 # same connection
mcpdo --conn https://example.com/mcp tools/list   # URL-named connection
```

Naming the connection up front, as in `mcpdo connect @api https://example.com/mcp`, lets you use `@api` from then on.